**`mcp-registry-auth` with an Ed25519 key**

The `mcp-registry-auth` file is the proof record for HTTP authentication to the official MCP Registry (in preview). With Ed25519, it holds `v=MCPv1; k=ed25519; p=` followed by the base64 public key. Create it in the server project directory:

```bash
openssl genpkey -algorithm Ed25519 -out key.pem

PUBLIC_KEY="$(openssl pkey -in key.pem -pubout -outform DER | tail -c 32 | base64)"
echo "v=MCPv1; k=ed25519; p=${PUBLIC_KEY}" > mcp-registry-auth
```

These commands need OpenSSL 3.0 or later. The LibreSSL that macOS provides as its system `openssl` lacks Ed25519 in `genpkey`, so run `brew install openssl@3` and invoke that build explicitly.